**Citing only some search results is not possible in one request**

A developer might want Claude to cite a product guide while using another retrieved page without attribution. The Claude API rejects that arrangement with an error when both are sent as search results with different citation settings. The choice is made for the request as a whole: citations on for all search results, or off for all of them. In practice, `citations.enabled` must have the same effective value on every `search_result` content block that the request contains, wherever in the conversation the block appears.